**Reaching three without extra runs**

Suppose a chosen Claude API configuration has appeared in two full eval passes that removed kept changes, and then in the final re-run. It has three full passes, because a removal pass is credited to each configuration run in it and the final re-run is included in the total. Had it appeared in only two altogether, the report would label it provisional. Three is the number a measured latency search requires of every result and of the baseline, the current setup.